Priya maintains an internal directory screen for a property-management company. It shows the organization's user profiles from the Claude API, and the staff want them alphabetical. Her workaround downloads everything and sorts it in the browser.

The List User Profiles endpoint, `GET /v1/user_profiles`, can do the sorting itself. Its `order_by` query parameter chooses the sort field. The default, `created_at`, sorts by when each profile was created; the other value is `name`. Sorting by `name` ignores the case of ASCII letters, so "acme" and "Acme" are compared alike. Profiles that have no name come last whichever direction is used.

The direction comes from the separate `order` parameter, which defaults to `desc`, so an A-to-Z list needs `asc`:

```bash
curl "https://api.anthropic.com/v1/user_profiles?order_by=name&order=asc" \
    -H 'anthropic-version: 2026-10-21' \
    -H "Authorization: Bearer $ANTHROPIC_API_KEY"
```